**Troubleshooting: an MCP client sees no log messages, or malformed ones**

*Applies to:* Model Context Protocol (MCP) version 2026-07-28, method `notifications/message`. This logging notification is deprecated as of that version.

**Symptom: no log messages arrive.**
Log delivery is opt-in. A client asks for logs by setting the key `"io.modelcontextprotocol/logLevel"` in the `_meta` of a request, so check first that the key is present and spelled exactly that way. Next, confirm that the client handles the right method. The message type is `LoggingMessageNotification`, it flows from server to client, and its `method` is `notifications/message`.

**Symptom: messages arrive but fail validation.**
Start with the envelope, which needs `jsonrpc: "2.0"` and a `params` object, since `params` is not optional for this notification. Then compare the params with `LoggingMessageNotificationParams`:

- `level` is required, has the type `LoggingLevel` and gives the severity of the message.
- `data` is required and holds what is being logged.
- `logger` is an optional string with the name of the logger that issued the message.
- `_meta` is optional.

A message without `level` or `data` is faulty on the server side. A client that rejects a message for lacking `logger` is being stricter than the schema.

**Question: has the feature been removed?**
It has not. SEP-2577 deprecated `LoggingMessageNotification` and `LoggingMessageNotificationParams` as of 2026-07-28, and both remain in the specification for a minimum of twelve months. Consult the deprecated features registry, which covers them, before building more on this notification.